**Moving a codebase to a new language in six steps**

Moving a codebase from one language to another with Claude Code can follow a fixed sequence: create the map and the rules, stress-test the rules, translate everything, compile, run it, and match behavior. Prompts stored in `prompts/` carry out the steps, and a session should not invent its own process where one of those prompts covers the step. These instructions come from the CLAUDE.md file of Anthropic's Claude Code Migration Kit, published at anthropics/code-migration-kit-with-claude-code. That file serves as the operating manual for sessions in the kit and in any repository that has adopted it.